**Troubleshooting: a Managed Agents agent on Amazon Bedrock has no web tools**

**Symptom.** An agent built with Claude Managed Agents used `web_search` and `web_fetch` on the Claude API. After the team moved it to Amazon Bedrock, those two tools cannot be used.

**Cause.** Both belong to the agent toolset, the built-in tools that Claude calls autonomously in a session. Amazon Bedrock offers that toolset in beta, through the Managed Agents API, for all models. It leaves out web fetch and web search, however. The gap is a property of Bedrock.

**Changes that will not help.**

* Picking a different model does nothing for this problem. Every model on Bedrock has the same exclusion.
* Checking the beta header is worthwhile for another reason, since `managed-agents-2026-04-01` is required to use the agent toolset at all. Beta headers grant early access to experimental features and new model capabilities that are not yet in the standard API. This one does not add tools that Bedrock lacks.

**Fix for search.** Give the agent AWS's Web Search Tool through Amazon Bedrock AgentCore Gateway. This is the available path to web search on Bedrock, in place of the built-in `web_search`.

**What about fetch?** The AgentCore Gateway option addresses web search. If the agent depends on `web_fetch` to retrieve content from a URL, treat that dependency as a separate item, because the built-in tool is unavailable on Bedrock.